**The `spend_limits` table**

`spend_limits` is the Claude apps gateway table that stores the configured spend caps and pooled budgets. A cap limits a developer's spend per day, week or month, and a pooled budget gives a whole group one monthly budget (v2.1.316 or later on each gateway replica). Unlike the gateway's other spend-related tables, this one has no time-based retention window. Its entries persist until they are deleted via the API.